`ant`, the CLI that signs you in to the Claude API on your own computer, has an install script that you run with curl. It works on macOS, Linux and Windows Subsystem for Linux (WSL):

```bash
curl -fsSL https://platform.claude.com/install/ant.sh | sh
```

On macOS, Homebrew is a second way to install the same tool:

```bash
brew install anthropics/tap/ant
```